**Q: So I kicked off a `ROLLUP_BREAKDOWN` export in TRES Finance, then tried to find it by filtering on its export format, and got absolutely nothing back. What's going on?**

The cause is letter case. According to the tres-report-create skill for TRES Finance, the `exportFormat` value stored on a report is lowercase, for example `rollup_breakdown`, while the trigger uses UPPER_CASE such as `ROLLUP_BREAKDOWN`. An exact filter on the value that you triggered with therefore matches nothing. The skill says not to filter the `report` query by `exportFormat` to find a report. Filter by `name` instead, passing the exact `exportName` from the trigger, which the skill calls the most reliable match.